A tester at a cosmetics retailer asks the shopping assistant to put a lipstick in the cart. The conversation goes quiet, and he files it as a hang.

The developer checks the event stream of the commerce-agents shopping agent, Anthropic's reference agent running on Managed Agents (beta), and finds a `session.status_idle` event with `stop_reason: requires_action`. This means a write is waiting for confirmation. The app is expected to show its own UI at that point and reply with a `user.tool_confirmation`; the pause exists because writes are set to `always_ask` in the manifest.

The event is handled differently from ordinary output. An `agent.message` event is assistant text, and the app renders it as chat. The fix for the tester's report is to add the confirmation step to the app.